Extracting, interrogating and verifying the complete fact record of a matter, directly from Claude, is the stated purpose of one plugin in the Claude Marketplace. The tagline on its listing names four activities: "Organise, extract, draft, and verify the facts of your matter." That plugin is Mary, and its page is found at claude.com/marketplace/plugins/mary.